**We haven't upgraded our self-hosted Agent Proxy, yet a cloud call that used to work is now refused. Could the block rules have changed on their own?**

Yes. The blocks that `SELF_HOSTED_AGENT_PROXY_BLOCK_DANGEROUS_CLOUD_CALLS` turns on are applied by Anthropic's check of each request, so pinning the proxy's version doesn't freeze them. Calls can start failing in two situations: Anthropic adds calls to a type that you block, or Anthropic adds a new type while you use `all`.

To keep a fixed set of types, list them by name, for example `secrets,credentials,compute,storage`. That avoids picking up new types, but Anthropic can still add calls to a type on your list.